**Q: Flute count won't stick in my Fusion CAM script. No error. Why?**

Setting flute count through operation parameters fails silently, according to the CAD adapter reference in the Claude for Manufacturing plugin, which lists this among behaviors observed on the live Fusion connector. Flute count has to be set through `op.tool`. That route has a side effect: it resets the feeds on the operation. The order the reference prescribes follows from that. Set the tool first, set the feeds last, and then read both back to confirm that the tool and the feeds hold the values you intended.